`bot_notification`, `interactive_message_actions` and `chat_message.submit` are the Zoom Team Chat webhook events tied to user interaction in the Zoom plugin's Webhook Architecture guide. A `bot_notification` webhook is sent when a user messages the bot or uses a slash command. An `interactive_message_actions` webhook follows a button click by a user. A `chat_message.submit` webhook is sent when a user submits a form.